A technical writer named Ingrid works with a team that has its own release routine, and she wants to write it up as reusable instructions for Claude Code. Her concern is practical: she knows how developers check code, but not how to check that written guidance does its job.

The Superpowers plugin for Claude Code has a module called writing-skills for this. It teaches users to author new skills and to test them. Its method takes the principles of test-driven development (TDD), the practice in which tests must fail before the implementation is written, and applies them to documentation. Ingrid would use writing-skills to learn both halves of the job, drafting the release-routine skill and testing it. Authoring new skills is one of the capabilities Superpowers provides, alongside debugging and brainstorming.